**Up, Down, and the paging keys in a Claude Code mod**

Up and Down do different jobs in a Claude Code mod's focused pane or band, depending on the size of the drawing. While it fits, they move between controls. Once there are more rows than the pane or band can show, they scroll it, and so do Page Up, Page Down, Home, and End. Inside an `Input` (a text field) in the terminal, Up and Down move between the field's rows, and from the first or last row they move on to the control before or after it.